**Sensitive field protection in the built-in browser**

The built-in browser in Claude Desktop on third-party (3P) keeps certain fields out of Claude's screenshots and page reads: the password, one-time code, card, and Social Security number fields that it recognizes. Tasks need version 6.28899.2 or later, and Code sessions need version 18.35363.0 or later. The protection has limits. A script that Claude runs on a page can still read such a field, and in a Code session Claude still sees these fields on a `localhost` page and in a local file.